**Why be more careful with uploads before the pipeline is live than after?**

*A colleague says a blocked content scan is riskier while we set up our Claude Plugins API release pipeline than on a routine build. That sounds backwards to me.*

Your colleague is right, and the reason is pinning. A pinned plugin serves a version only when someone chooses it. During setup the plugin may not be pinned yet, and members of an unpinned plugin can lose it after an upload.

By the time you are handling a new build, the plugin is pinned. A scan that blocks the build's version leaves the served version in place, and members keep it in the meantime. Any upload at that stage is made as the next build.